To fix browser microphone uploads to Zoom Scribe where the first chunk transcribes but later chunks come back empty, each chunk gets its own recorder. The app starts a recorder, captures one chunk window, stops it, uploads the resulting blob and begins a new recorder for the following chunk. "Common Drift and Breaks", the Scribe troubleshooting guide in the partner-built Zoom plugin of anthropics/knowledge-work-plugins, prefers this per-chunk rotation for standalone chunk uploads over a single long `MediaRecorder.start(timeslice)` session.